The Zoom for Claude connector has four canvas collaborator tools, each beginning with the prefix `canvas_`. Its Claude marketplace tool list names them as `canvas_add_file_collaborators`, `canvas_list_file_collaborators`, `canvas_modify_file_collaborator_role`, and `canvas_remove_file_collaborator`. The add and list tools use the plural "collaborators," while the modify and remove tools use the singular "collaborator."